**Decision guide: revoke access, unlink, or move a linked cloud account**

Linking an AWS account, Google Cloud project, or Azure subscription in Anthropic's Verification Portal creates two separate things. One is the verification access that your cloud admin granted to Anthropic, such as the `AnthropicVerification` role on AWS or the Reader role on an Azure subscription. The other is the link between the cloud account and your Anthropic organization. They are undone in different ways, so start from the outcome you want.

**You want Anthropic's verification access gone from your cloud.** You can do this yourself, whenever you choose. Open the account's page in the portal and follow the instructions under **How to revoke**. The link survives the removal. The cost applies to AWS accounts and Google Cloud projects: refreshing the linked account isn't possible until the access has been granted again.

**You want the account unlinked.** Revoking access won't achieve that, and you can't unlink the account yourself. Ask your Anthropic account team or Anthropic support.

**You want the account under a different Anthropic organization.** A move goes through the same contacts as an unlink, namely your account team or Anthropic support.

| Goal | Who does it |
| --- | --- |
| Remove verification access | You, using **How to revoke** |
| Unlink the account | Contact account team or Anthropic support |
| Move to another organization | Contact account team or Anthropic support |